**I turned off Enforce verdicts for Inference hooks and my server got more traffic a few seconds later. Is the switch broken? Did I lose my setup?**

Neither. **Enforce verdicts** is the main control for Inference hooks in Claude Enterprise: while it's off, none of the check switches sends anything to your AI security server. Turning it off stops all checks and keeps your configuration.

The change takes about a minute to reach every Anthropic server, and requests already in flight finish under the previous setting, which fits what you saw. The same delay of roughly a minute applies when you turn enforcement on, and when you change a check switch or a value such as the file timeout or size limit.